Halfway through a data migration on her Windows laptop, a developer watches Claude Code run a very long shell command that fails at once. The Bash tool's output reads `unexpected EOF while looking for matching`, though the script looks well formed.

Her organization has set `disableWindowsBashCommandSplit` to `true` in managed settings (Claude Code v2.1.319 or later). That key makes Claude Code pass a long command to Git Bash as one argument instead of splitting it. Without the split, Bash commands of about 7,000 characters or more can be truncated, and so can shorter commands that contain many quotes. A truncated command usually fails with a syntax error like the one she saw.

Because the key is managed-only, her own settings files can't set it. The remedy is to ask Claude to break the long command into shorter commands.